**`sensitivityLabels` and Claude for Excel, PowerPoint, Word, and Outlook**

The `sensitivityLabels` list makes Claude Desktop's local Microsoft 365 connector block files and email that carry chosen Microsoft Purview labels. It doesn't block content in Claude for Excel, PowerPoint, Word, and Outlook. Although the connector does check Word, Excel, and PowerPoint files and Outlook email, those Claude products are a separate surface that this list doesn't reach.